# Lab exercise: three experiments with Claude's web search tool

This lab uses the Claude Messages API and the Anthropic Python SDK. Web search gives Claude access to current web content, and you enable it for a request by adding an entry to `tools`.

**Experiment 1: the baseline.** Run this script unchanged:

```python
import anthropic

client = anthropic.Anthropic()

response = client.messages.create(
    model="claude-opus-5-6",
    max_tokens=4096,
    messages=[{"role": "user", "content": "What's the weather in NYC?"}],
    tools=[{"type": "web_search_20250305", "name": "web_search", "max_uses": 5}],
)
print(response)
```

The `max_uses` value of 5 allows at most five searches in the turn. If the call fails with a 400 `invalid_request_error` saying that web search is not enabled, an administrator has disabled it for your organization. It is on by default, and the switch is in the Claude Console at platform.claude.com/settings/capabilities, where administrators can also restrict the domains it searches. This failure rejects the whole request, so there is no error code inside a search result to look for.

**Experiment 2: size the cap.** Replace the prompt with a comparison of several products and decide whether 5 is still enough. Single-fact queries typically take 1–3 searches, whereas comparative or multientity research can take 10 or more. Leave some headroom, because a failed search counts against the limit too.

**Experiment 3: localize.** Add this field to the tool entry:

```python
"user_location": {"type": "approximate", "city": "San Francisco", "country": "US"}
```

The `type` must be `approximate`, and at least one of `city`, `region`, `country` or `timezone` must be present. `region` is a region or state, and `timezone` is an IANA time zone ID such as `America/Los_Angeles`. `country` takes a two-letter ISO 3166-1 alpha-2 code, and an unsupported code produces a 400 error.